Jonas was a barista until the café owner put him in charge of promoting a second location. He does not know how to write a headline, what changes between an email and a social post, or how to split a small budget.

Two skills in Anthropic's Marketing plugin cover this ground. A skill here is a named area of guidance bundled with the plugin. For the writing, the `content-creation` skill covers content type templates, writing best practices by channel, SEO fundamentals, headline formulas and CTA (call to action) guidance. For the promotion as a whole, the `campaign-planning` skill covers campaign frameworks, channel selection, content calendar creation, budget allocation and success metrics.

Jonas's headline and channel-writing questions fall under `content-creation`. Choosing which channels to use, scheduling the posts and dividing the money fall under `campaign-planning`.